A language-tutoring app has an agent that calls the app's own vocabulary lookup. The developer's draft follows the order that seems obvious: post the learner's question, then start listening for what the agent does.

For a basic Claude Managed Agents streaming loop with custom tools (functions your client runs), reverse those steps. Open the event stream first, then send the `user.message` while the stream is live. In the Python SDK, the send goes inside the `with` block, ahead of the iteration:

```python
with client.beta.sessions.events.stream(session.id) as stream:
    client.beta.sessions.events.send(
        session.id,
        events=[{
            "type": "user.message",
            "content": [{"type": "text", "text": "What does 'mariposa' mean?"}],
        }],
    )
    for event in stream:
        ...  # handle agent.custom_tool_use and other events
```

With this order, the loop is already connected when the agent starts work and issues `agent.custom_tool_use` events for the lookup.